A podcast about famous computer hacks pays for script drafting out of listener donations, and the host reconciles the bill monthly. One draft began on Claude Fable 5.2 (`claude-fable-5-2`), was declined partway, and was completed with `claude-opus-4-8` as the backup. Her spreadsheet prices the whole thing at a single rate.

That spreadsheet needs two lines. Under the Claude API's server-side refusal fallbacks (the beta `fallbacks` parameter, which re-runs a policy-declined request on another model within the call), a mid-stream decline is billed at normal rates. The rescue is then billed at the fallback model's own rates, here those of `claude-opus-4-8`. Cache repricing is applied automatically, so she has nothing to request or adjust.

A decline that arrives before any output is a separate case. Its billing is described under [How refusals are billed](https://platform.claude.com/docs/en/build-with-claude/refusals-and-fallback#how-refusals-are-billed), and the mid-stream rule shouldn't be assumed to cover it.